**Q: If workspaces are disabled and I run `/ip-legal:matter-workspace` anyway, I should get an explanation instead of an error, right?**

That is what the skill specifies. The matter-workspace skill in the ip-legal plugin of Anthropic's claude-for-legal repository has Claude check the `## Matter workspaces` section of the practice-level CLAUDE.md. When `Enabled` is `✗`, the skill tells Claude not to run it and also not to error, because the disabled state is the expected one for in-house users. Claude is instructed to explain that matter workspaces are off. For users who actually work across multiple clients, it is told to suggest re-running the setup interview and selecting a private-practice setting:

```
/ip-legal:cold-start-interview --redo
```

Other users are told that they don't need the command at all.